The case for fine-grained tool streaming on the Claude API is latency. It removes the server-side buffering step that standard buffered streaming applies to tool input, so the first fragment of a large parameter, such as a document or a block of code, arrives sooner. Latency-sensitive applications with tools that take such parameters are the intended fit. In exchange, the API does no JSON validation on the streamed input, and the client has to cope with partial or invalid JSON.